At a laser-engraving shop, software asks Claude where the blank area on a photographed item is, and the machine cuts at that spot. A wrong scale ruins the piece. The owner's developer wants to know whether any path, however unusual, lets a shrunken photo slip through.

For images marked on Claude's Messages API with this field, none does:

```json
"transformations": { "oversized_image": "error" }
```

An image block that sets `"error"` never reaches a Claude model resized. That holds in every mode of the server-side fallback feature, which is in beta.

The guarantee also covers a marked photo whose dimensions cannot be determined: it is rejected rather than passed along. That rejection has its own wording, reporting that the image's source dimensions could not be determined, and differs from the usual message about downsizing. The shop's error handling should expect both messages.